**Creating the server instance in TypeScript**

Before tools can be registered, a Model Context Protocol (MCP) server needs an instance to hold them. With version 2.0.0 or higher of the TypeScript MCP SDK, the example weather server supplies the name `"weather"` and the version `"1.0.0"` to a constructor imported from `@modelcontextprotocol/server`:

```typescript
const server = new McpServer({ name: "weather", version: "1.0.0" });
```

Creation of the instance and registration of the two weather tools, `get_alerts` and `get_forecast`, happen together in one function with the signature `buildServer(): McpServer`.